**Q: Does Anthropic have a walkthrough for building an agent that handles on-call incidents?**

Yes. Anthropic has a webinar called "Cooking with Claude: Building an SRE Incident Response Agent," and it is available on demand. SRE stands for site reliability engineering. The presenter is Gagan Bhat from Anthropic's Applied AI team, and the agent is built with Claude Managed Agents. The session is a hands-on build: the agent gets wired together end to end, live in the terminal. Along the way it covers starting the agent from a webhook, attaching a Skill for the team's runbook conventions, adding custom tools, requiring human approval for a destructive action, and reading the session trace in the Console.